**Q: I'm citing Anthropic's 61% retail saving in a proposal. Can I write "no accuracy loss"?**

That wording overstates it. In Anthropic's first `hillclimb` search on tau2-bench retail (a Claude API skill command), the final setup was Claude Sonnet 5 at `low` effort with one prompt edit. On three fresh runs it passed 74.3% of the 57 held-out tasks, 1 task under the 76.0% of the starting point, Claude Opus 5 at the default effort. The result stayed inside the 2-point band set before the search, but by only 0.14 of a task. It also fell below the floor of 43 of 57 (75.4%) that the search used for its verdicts. An accurate line is "61% cheaper, within a preset 2-point band by a narrow margin."